**Same agent, different verdict on another machine**

*A grader for my Claude coding agent passes on my laptop and fails on a colleague's. It checks the repo for a file. What's going on?*

One thing to suspect is that the grader has escaped its fixture, the controlled setup for the case. A grader that does so measures the environment, not the agent. The `/claude-api hillclimb` workflow has you spot-check each grader that a gate depends on before round 1, confirming two properties. First, it reads the artifact that the agent actually writes. Second, nothing outside the fixture can flip its verdict, including host repo state, pre-seeded files and the wall clock. In your case, look at whether the check is reading the host repo instead of the agent's own output.